The header `PRIVILEGED & CONFIDENTIAL — ATTORNEY WORK PRODUCT` belongs on an internal draft, a pre-send brief and a triage memo, but not on the cease-and-desist letter that is actually sent. The dividing line is the recipient: the outgoing letter is read by the counterparty. Claude is given this rule for leaving the work-product header off outgoing letters by the `cease-desist` skill, part of Anthropic's IP Counsel plugin (`ip-legal`) in the repository `anthropics/claude-for-legal`.